**A gateway, an SDK, and a no-thinking workload meet Claude Sonnet 5.6**

Consider an app that calls Claude through a gateway and has always run with thinking off. Before switching, its developers confirm that the gateway, SDK, region, deployment, and platform all support the new model. Thinking can't be disabled on Claude Sonnet 5.6, so they adopt adaptive thinking, set effort to `low`, and allow more output tokens. These are the first two items in the migration checklist for Messages API code, and they accompany the new model ID, `claude-sonnet-5-6`.